**Q: Beginner question, sorry! If Claude Sonnet 4.6 can look at pictures, can it also send a picture back? I'd like to upload a product photo and get an edited version.**

It can look at the photo, but it can't return one. Claude Sonnet 4.6 (`claude-sonnet-4-6`) takes text and images as input, and its output is text. For your product photo, that means a written result, such as a description or an answer to a question about the image, and not an edited image.

The model works within a context window of 1M tokens, and a response on the synchronous Messages API can run up to 128K tokens. Sonnet 4.6 is a legacy model, so consider Claude Sonnet 5.6, the current Sonnet, for a new project.